Two services power a podcast platform: one writes episode titles on Claude Haiku 5.5, and the other turns transcripts into show notes on Claude Sonnet 4.5. Both are moving to Claude Sonnet 5.6, and the developer needs to know which budget to redo.

The answer follows the tokenizer, which splits text into tokens. Claude Sonnet 5.6 uses the same tokenizer as Claude Haiku 5.5, Sonnet 5.5 and Sonnet 5, so the title service's text counts the same. Coming from Claude Sonnet 4.5, Sonnet 4.6, Sonnet 4 or Haiku 4.5, the same text produces about 30 percent more tokens, depending on the content. The show-notes service therefore needs its `max_tokens` and cost estimates revisited.

Measure both services anyway. The API can add a different number of tokens for the system prompt and tools, so compare token usage on a few whole requests.